**Turning off one server from `managed-mcp.json`**

An administrator, or a user, may want one server from the organization's deployed `managed-mcp.json` not to start in Claude Code. Leaving it off the allowlist is not a reliable way to do that, since from v2.1.305 a server in the file has to appear in `allowedMcpServers` only when it uses `${VAR}` environment-variable expansion outside its `env` block. The dependable control is the denylist: put a matching entry in `deniedMcpServers`, in managed settings or in user settings.